In her home-made mail automation, a graduate student imports all of her rule scripts in one block. A mistake in a single script stops the whole load, and none of her rules run that day.

The email-agent demo in Anthropic's claude-agent-sdk-demos repository loads such scripts, called listeners, one file at a time. Its TypeScript class `ListenersManager` uses a dynamic import wrapped in a try/catch:

```typescript
try {
  const filePath = join(this.listenersDir, filename);
  const module = await import(`${filePath}?t=${Date.now()}`);
  // register the listener
} catch (error) {
  console.error(`Error loading listener ${filename}:`, error);
}
```

An error in one file is logged together with that file's name, and the remaining files still load. The import path also carries a query string, `?t=` followed by the current timestamp from `Date.now()`. With this pattern she loses only the broken rule, and the log tells her which file to open.